Order matters when a migration from an existing Anthropic organization comes with a private offer: finish signing up first, and let acceptance follow. The offer itself is located for you, since the AWS Console performs the lookup as part of sign-up and then shows a prompt for accepting it in AWS Marketplace. The discount counts only from acceptance, never for earlier usage. This sequence applies to Claude Platform on AWS.